**Troubleshooting: a deny entry for `BashOutput` does nothing in the Python Agent SDK**

*Symptom.* An agent built with the Python Agent SDK lists `BashOutput` or `TaskOutput` in the `disallowed_tools` option, or names one of them in a deny rule. Claude still sees what its background tasks produced, and no warning appears.

```python
options = ClaudeAgentOptions(disallowed_tools=["BashOutput", "KillShell"])
```

*Cause.* Claude Code v2.1.277 removed the built-in `TaskOutput` tool. That tool fetched output from a background task, whether running or completed, and `BashOutput` was an alias for it. Claude now gets the same information by opening the task's output file with the `Read` tool. A `disallowed_tools` entry or deny rule that still carries either old name is ignored, and the SDK gives no warning about it.

*The other entry still works.* `KillShell` in the list above is a different case. It is a previous name of `TaskStop`, the built-in tool that stops a background task, and so is `KillBash`. Both names remain valid in permission rules, in hook matchers, and in the `tools`, `allowed_tools`, and `disallowed_tools` options.

*Fix.* Delete the `BashOutput` and `TaskOutput` entries, since they have no effect from v2.1.277 on, and treat `Read` as the tool through which background output reaches Claude. Renaming `KillShell` to `TaskStop` is optional.

*A related check.* Code that inspects the input of `TaskStop` calls should look at `task_id` (`str | None`), the ID of the background task to stop. The input also has a `shell_id` field, which is deprecated in favor of `task_id`.